**`from anthropic import Transport` no longer works on 1.x. Did it move to another module in the package?**

It was removed. Version 1.x of the `anthropic` Python SDK dropped both transport type re-exports: `anthropic.Transport` and the async one, `AsyncTransport` in `anthropic._types`. Take the base classes directly from `httpx2`, the maintained `httpx` fork that the SDK now runs on:

```python
import httpx2

def use_sync(transport: httpx2.BaseTransport): ...

def use_async(transport: httpx2.AsyncBaseTransport): ...
```

`httpx2.BaseTransport` covers the synchronous case and `httpx2.AsyncBaseTransport` the asynchronous one. `httpx2` arrives transitively with `anthropic`, but once your own modules import it directly, add it to your declared dependencies as `httpx2>=2.0`.